# Checking the Order of Operations in an Electron Meeting SDK Integration

The Zoom plugin for Claude gives three reasons why sequence matters in an Electron app built on the Zoom Meeting SDK. Each can serve as a check when reviewing an integration.

**A controller call fails or does nothing.** Look at when the call is made. The plugin's lifecycle guidance says that controller operations issued before successful authentication or a successful meeting join usually fail or no-op (a no-op is a call that has no effect). In the recommended order, the controllers and events for audio, video, participants, chat and share are bound after the app has joined or started the meeting. An audio or chat controller operation placed ahead of the join is out of sequence.

**Deciding where settings belong.** Put them ahead of the join. The guidance says that settings should be applied before meeting join where possible. The words "where possible" are part of the advice, so it is a preference and not an absolute rule. Settings and meeting controllers thus fall on opposite sides of the join: settings before it, controller binding after it.

**Deciding when to add raw data.** Raw data and advanced modules are an optional step, placed after the meeting controllers and events have been bound.

**Stale state or leaked callbacks after a relaunch.** Check the shutdown path. The plugin states that cleanup prevents stale state and callback leaks on app relaunch, and its lifecycle ends with leaving the meeting and releasing SDK resources cleanly.